Claude Opus 5.6 matches Claude Mythos 5.2 on four points: 1M-token context, 128K max output, a Moderate comparative latency rating and adaptive thinking that is always on. They part on price and recency. Opus 5.6 costs $4 input and $20 output per million tokens, half of the $8 and $40 for Mythos 5.2, and its reliable knowledge cutoff is October 2026 against June 2026. Mythos 5.2 is available only to verified organizations.